An engineer at a device startup has a list of cleared products similar to his own, but he doesn't know which details to pull from each record to judge whether human data was needed.

The 510(k) Research Track (Step 2A.3b) of the clinical-trial-protocol skill, in Anthropic's anthropics/healthcare repository, gives Claude a fixed list to extract for every predicate, meaning each previously cleared device used for comparison:

- K-number, device name and manufacturer
- Clearance date
- Indications for use
- Technological characteristics: design, materials and mechanism
- Clinical data: whether it was required, its type and its sample size
- Testing performed: bench, animal or human studies

The last two items address the engineer's question directly. Claude draws these details from 3-5 recent predicates in the FDA 510(k) Database, on this track for Class I/II devices with predicates.